Three tools, two whose names begin with "query" and one whose name begins with "list", make up the tool set of a Claude marketplace plugin that connects AI systems to a Microsoft service. The two query tools are `query-analytics-data` and `query-documentation-data`, and the listing tool is `list-session-recordings`. All three belong to the Microsoft Clarity plugin, which the marketplace describes as an MCP server for Microsoft Clarity.